**A tool call that needs a third-party service**

Consider a Model Context Protocol (MCP) client connected to a server that integrates with various third-party services. The client calls a tool that depends on one of them, so the server must have credentials for it. In obtaining them, the server acts as an OAuth client of the third party's resource server while remaining an OAuth resource server for the MCP client. The 2026-07-28 MCP specification calls this arrangement external (third-party) authorization, and the server initiates it with URL mode elicitation, which directs the user to an external URL.